`claude_ai_project_sharing_enabled` is the `type` of the `ClaudeAIProjectSharingEnabled` entry in the Claude Compliance API. It appears in the `updates` array of a `ClaudeOrganizationSettingsUpdated` activity from `GET /v1/compliance/activities` and records that the organization's Claude.ai project sharing setting was changed. That setting decides whether members can share projects with new recipients, meaning people, groups, or the whole organization.

```json
{
  "type": "claude_ai_project_sharing_enabled",
  "current_value": true,
  "previous_value": false
}
```